A game studio finished its trial of letting Claude take part in pull request sign-off, and Mei, the build engineer, has to write a rollback checklist that won't leave merges stuck or old sign-offs counting.

The feature under trial is Claude Approvals, a GitHub pull request check that reports who still has to approve. Turning it off follows this order:

1. Check how GitHub treats stale approvals. Where approvals are required, turn on **Dismiss stale pull request approvals when new commits are pushed**.
2. Stop requiring the check by removing **Claude Approvals** from the required checks of each branch protection rule and ruleset.
3. Turn Approvals off for the repository, the GitHub organization or the whole Claude organization.
4. Dismiss Claude's approving reviews on open pull requests.

Suspending or uninstalling the Claude GitHub App, or unlinking the GitHub organization, belongs after Approvals is off.